An engineer at a university builds an onboarding tool that configures Claude for each new course's Slack channel. For the chemistry channel, which plainly exists in Slack, the lookup comes back with nothing:

```python
client = anthropic.Anthropic()

page = client.beta.organization.claude_tag.slack_channels.list(
    slack_workspace_id="T01ABCD2EFG",
    slack_channel_id="C05HJKL6MNP",
)
```

This Python SDK call belongs to the Claude Tag API, which manages Claude's settings in Slack and is in beta for Claude Enterprise organizations only. The API identifies channels by IDs that start with `slch_`. When the list is empty, the fix is to set up the channel, which gives it such an ID.

If the university runs a Slack Enterprise Grid, one check comes earlier: look for the channel under the Grid's ID first. Set up the channel only when that search finds nothing either.